**How does my working model phrase its question to the advisor? I want to control the query parameter it sends.**

There is no query parameter. In Claude Managed Agents (beta header `managed-agents-2026-04-01`), the advisor entry in the `multiagent.agents` roster names a more capable model, and at runtime the platform exposes it to the working model's primary thread as a tool called `advisor`. That tool accepts no input. The advisor model reads the entire conversation up to the moment of the call, so the working model never writes a question for it. What you can shape is timing: the agent's system prompt sets the policy for when the working model reaches for the `advisor` tool.